**Q: I assumed the Claude Cookbook zoom tool throws an exception when Claude requests a region outside the image, so I was going to wrap it in try/except. Right?**

A bad region does not raise. The Python function `handle_zoom()` first clamps the coordinates to the bounds of the image Claude viewed (`view_w` by `view_h` pixels), so a region that overshoots an edge is simply trimmed. If `x1 >= x2` or `y1 >= y2` after clamping, it returns an error message in a text block as the tool result:

```python
x1, x2 = max(0, min(x1, view_w)), max(0, min(x2, view_w))
y1, y2 = max(0, min(y1, view_h)), max(0, min(y2, view_h))
if x1 >= x2 or y1 >= y2:
    return [
        {
            "type": "text",
            "text": "Error: invalid region (need x1 < x2 and y1 < y2, within the image)",
        }
    ]
```